While prototyping a recipe-development tool, a developer runs dozens of trial sessions in which agents propose and critique dishes. He has been treating each run as throwaway, and wonders whether the conversations vanish when the agents finish or whether he has cleanup to do.

In Claude Managed Agents (beta), they stay. Sessions are stateful resources, and their transcripts persist until you delete them. An agent finishing its work doesn't remove the transcript, so he can come back to a promising trial later, and he has to delete the trials that he no longer wants.

Managed Agents also has a specific standing on ZDR (zero data retention): it is not eligible for ZDR. The one exception is self-hosted Managed Agents under Legacy ZDR.